The request in a tutoring marketplace's Ruby backend succeeds, but its developer is left holding a response object and cannot see where the student's chosen subject ended up.

He sent a raw JSON schema through Claude's structured outputs, the feature that makes the reply conform to that schema. In the Claude Ruby SDK, the answer is JSON text inside a content block, and three steps extract it. Find the block in `response.content` whose `type` equals the symbol `:text`, read its `.text`, and hand that string to `JSON.parse`.

```ruby
text = response.content.find { it.type == :text }.text
lesson = JSON.parse(text)
p lesson["subject"]
```

The last line uses a quoted key on purpose. His schema declared the property with a symbol key, as `subject: { type: "string" }`, yet the parsed hash is keyed by strings. The value is under `lesson["subject"]`, not `lesson[:subject]`.